Correct scopes don't guarantee that a member write succeeds in a Claude Enterprise organization, because the identity provider may control the data being changed. An Admin API removal that comes back as 400 can mean that membership is under the provider's control, and the person must then be removed there. A role update that comes back as 400 can mean that the provider controls roles. The setup behind the first case is SCIM membership management, and the second arises under advanced SSO or advanced SCIM provisioning.